# Case study: grading a draft server certificate for an MCP tunnel

A team running an MCP tunnel on Claude Platform (research preview) chose to issue certificates from its own PKI. Its proxy has two routes, `wiki` and `tickets`. Before deploying, the team compared its draft server certificate, the one the proxy presents during inner TLS, with several of the tunnel's requirements.

| Property | Draft | Verdict |
| --- | --- | --- |
| Issuer | An intermediate under a registered root CA | Fails |
| Key and signature | RSA 2048-bit, SHA-256 | Passes |
| Subject Alternative Name | `wiki.<tunnel-domain>` only | Misses `tickets` |
| `ExtendedKeyUsage` | Present, without `serverAuth` | Fails |
| Validity | Within its period | Passes |

**Issuer.** A CA registered on the tunnel must sign the server certificate directly, and intermediates are not permitted.

**Key and signature.** The draft sits at the minimum. The floor is RSA 2048-bit or ECDSA P-256, with a signature of SHA-256 or stronger. That floor and the validity rule bind the CA certificate too.

**Names.** Every route needs a DNS name matching `<route>.<tunnel-domain>`. The team can add `tickets.<tunnel-domain>` or switch to `*.<tunnel-domain>`, which covers all routes.

**Extended key usage.** The extension may be absent. Once it is present, `serverAuth` must be among its values.

One engineer pointed out that these checks exist only because the team uses its own PKI. The setup component would have generated compliant certificates automatically: a 90-day RSA 4096-bit server certificate with a wildcard SAN, and an ECDSA P-256 CA that lasts 5 years.